A new project space at an escape-room booking service needs two occupants: the engineer who joined this week and the machine identity that runs overnight jobs. The developer scripting it in Python assumed that a single call would add both.

The Claude Platform Admin API approaches them from opposite sides. A person is added from the workspace, so the workspace ID comes first. A service account is added from the account, so its own ID comes first.

```python
client.beta.organization.workspaces.members.add(
    ws.id, user_id="user_...", workspace_role="workspace_developer"
)
client.beta.organization.service_accounts.workspaces.add(
    sa.id, workspace_id="wrkspc_...", workspace_role="workspace_developer"
)
```

In this code `ws` is a workspace object and `sa` is a service account object. Both calls use `workspace_role`. The second one requires an `org:admin` OAuth token, read from `ANTHROPIC_AUTH_TOKEN`, since service account endpoints reject API keys.